A site reliability engineer named Nkechi watches Claude Code go quiet: the network is still up, but nothing more is arriving. She wants to know how long it will keep trying before she has to step in.

This is a stalled response stream, and Claude Code gives it far fewer chances than the usual 10 retries. Two moments qualify: the response headers are in but none of Claude's response has followed, or Claude has finished thinking and has not begun any text or tool call. In both, Claude Code aborts the stuck connection and streams the request one more time at most.

If that second attempt stalls after thinking but ahead of any text or tool call, the turn ends with `The response stalled before a response was produced`. Versions before v2.1.227 worded it `Response stalled while thinking, before producing a response`.